**A support ticket about refused requests when the cap looks fine**

A customer may report that their cap for an app has room left while requests billed to them keep failing. Two other explanations remain: the organization may have reached its **Monthly spend limit**, or it may lack credit that can pay. In the Linked billing beta on Claude Platform, the cap, the limit and missing credit all produce one undifferentiated error, `linked_organization_spend_limit_reached`, so support should have the customer look at each of them.